Every month, a bookkeeper named Hamid chases a dozen suppliers for their bills, which arrive scattered across email threads. He would prefer that suppliers upload the documents themselves so that he can collect them in his cloud storage.

Dropbox has a feature for this called a file request, which is used to collect uploads. The Dropbox plugin for Claude can both create file requests and inspect them, so Hamid can set one up or look at an existing one from inside Claude. The plugin's listing in the Claude plugin marketplace gives an example that matches his situation almost exactly: "Create a Dropbox file request for vendor invoices." Once the plugin is installed and Dropbox OAuth is complete, he types that sentence in plain language, and he can later ask Claude to inspect the request.